**Two omissions that hand every pod a route to the Claude API**

Leaving out the namespace and leaving out the audience are the two mistakes that together expose a federated Claude API setup on Kubernetes. With no namespace or name in the subject pattern, a Workload Identity Federation rule cannot tell one service account from another, and whichever pod asks can receive an Anthropic token. With no audience requirement, the default-audience token already projected into each pod qualifies as well. In rule terms, the first mistake is a `subject_prefix` of `system:serviceaccount:*`, and the second is a `match` block that has no `audience` matcher.